**Datadog plugin for Claude Code**

The Datadog plugin is an entry in the Claude plugin marketplace on claude.com. According to its listing, it lets a person use Datadog directly in Claude Code. The connection runs through a Datadog MCP server that is preconfigured, meaning the server comes already set up as part of the plugin. The marketplace listing states that the Datadog plugin is in preview.